**Q: We're happy letting Anthropic host the storage and have no team to review safety findings. We'd only like Anthropic's human review off. Which feature fits?**

Enterprise Data Controls. It lets you turn off Anthropic Human Review, where a small Anthropic team can review what automated safety monitoring finds, while the workspace stays on Anthropic-managed storage. It's in beta on Claude Platform.

The other option, Enterprise Frontier Safeguards (EFS), is for organizations that want to bring their own storage and do their own review, which is more than you're describing.

One platform caveat: on Claude Platform on AWS and on Claude Models on Google Cloud (Anthropic managed), using EFS is the only way to turn Anthropic Human Review off.